**Q: After upgrading the Anthropic C# SDK to 11.0.0, did something change with properties? I thought only 12.0.0 had a breaking change.**

Both releases listed it. Version 11.0.0 of the Anthropic C# SDK, released on 2025-12-01, marked one breaking change: client properties switched to readonly types. Version 12.0.0, released on 2025-12-10, listed that same breaking change again. If you are moving from a 10.x release to either version, review any code that depends on the types of SDK properties.

The two releases also shared a performance improvement. Each one listed asynchronous deserialization in `HttpResponse`, the SDK's HTTP response type. The readonly change was the only breaking item in either release.